Reading or exporting membership data leaves a record in the Compliance API activity feed, alongside the changes to that data. Exporting the organization's members list as a CSV file is logged as `org_members_exported`. Viewing a user is `org_user_viewed`, and listing users is `org_users_listed`. For invites, the matching types are `org_invite_viewed` and `org_invites_listed`. This request returns only the CSV exports:

```
GET /v1/compliance/activities?activity_types[]=org_members_exported
```